Duplicate events or monitors in Datadog can result from sending the same write twice. An event posted two times through `POST /api/v1/events` produces two events, and a monitor created twice exists twice. Where a retry might happen, the datadog plugin's `datadog-api` skill in Anthropic's claude-tag-plugins repository advises checking first whether the item already exists. The reason given in its API reference: "None of the write endpoints are idempotent."